**Report results that arrive too late**

A marketing analytics product puts slow report jobs on a background queue. When Claude's script asks for a report, the API response pauses, and the developer's worker plans to reply just before the `expires_at` timestamp on that response. By then the script has already given up.

In programmatic tool calling on the Claude API, Claude's Python code calls the developer's tools from a code execution container (`code_execution_20260120` or later) and waits for each result. That wait ends after about 4 minutes. The `expires_at` value on the paused response falls after the call times out, so it is the wrong deadline to schedule against.

The worker should send each tool result as soon as it is ready. If report jobs approach 4 minutes, the developer should consider making the tool itself run faster.